**Generating `state` in the Zoom plugin's Node.js example**

The Node.js example in the Zoom plugin, a partner-built Claude plugin for Zoom integrations, creates the OAuth `state` value inside its `/auth` route. `state` is the parameter that protects the flow from Cross-Site Request Forgery (CSRF). The example loads the `crypto` module, produces a cryptographically secure random value with `crypto.randomBytes(16).toString('hex')`, and stores it server-side in the session as `req.session.oauthState`.

```javascript
const crypto = require('crypto');

app.get('/auth', (req, res) => {
  // Generate cryptographically secure random state
  const state = crypto.randomBytes(16).toString('hex');

  // Store in session (server-side)
  req.session.oauthState = state;
  // ...
});
```